**For an internal timeline I'm writing: on what date did Claude Fable 5 come back, and was it only that model?**

July 1, 2026, and it covered two models. On that date Anthropic restored access to both Claude Fable 5 (`claude-fable-5`) and Claude Mythos 5 (`claude-mythos-5`). For your timeline, the pair had first launched on June 9, 2026: Claude Fable 5 was open to all customers, while Claude Mythos 5 was for Project Glasswing participants. Anthropic pointed readers to a statement with more information about the restoration, at https://www.anthropic.com/news/redeploying-fable-5, which is the link to cite alongside the date.